Date-range rollup mode, set with `starting_date` and `ending_date` on Get Connector Usage (`GET /v1/organizations/analytics/connectors`), aggregates rows over a whole range. In this beta Claude API endpoint for Claude Enterprise organizations (`read:analytics` key), rollup computes `managed_auth_distinct_user_count` and `individual_auth_distinct_user_count` exactly over the window, as distinct users with at least one qualifying day, only when the window starts on or after 2026-07-01. A range that begins earlier reports every managed-auth field as null and never gives a partial-window value.

```
GET /v1/organizations/analytics/connectors?starting_date=2026-07-01&ending_date=2026-08-01
```